To find out whether `seedance-2.0-r2v` is still in QuickDesign's model registry before a non-trivial video job, an agent runs this QuickDesign CLI command:

```bash
quickdesign video models | jq '.data[] | select(.slug | contains("r2v") or contains("v2v"))'
```

A missing entry means the registry has moved on, and the closest replacement is chosen. Nothing else in the method changes except the syntax details in the model card, `models/seedance-2.0-r2v.md`, which get adjusted or joined by a new card. The QuickDesign skill's UGC video pipeline calls this step its pre-flight check.